Will current Developer API keys be altered if an organization carves out some Claude Platform traffic for Zero Data Retention? Not when it does so with a new workspace. Enterprise Frontier Safeguards (EFS), in beta for eligible organizations, applies to all requests and models in a workspace, so partial use calls for separate workspaces. Adding one leaves the earlier workspaces untouched, along with the Developer API keys that belong to them.